# Price Tiers Within the Claude Opus and Claude Sonnet Families

A family name does not determine a Claude model's price. Versions group into tiers, shown here in USD per million tokens (MTok). Writes store a prompt prefix in the 5-minute or 1-hour prompt cache, and hits read it back.

| Models | Input | 5-minute write | 1-hour write | Hit | Output |
| :-- | :-- | :-- | :-- | :-- | :-- |
| Opus 5.6, 5.5 | $4 | $5 | $8 | $0.20 | $20 |
| Opus 5, 4.8, 4.7, 4.6, 4.5 | $5 | $6.25 | $10 | $0.50 | $25 |
| Opus 4.1, 4 | $15 | $18.75 | $30 | $1.50 | $75 |
| Sonnet 5.6, 5.5 | $2 | $2.50 | $4 | $0.10 | $10 |
| Sonnet 5 | $2 | $2.50 | $4 | $0.20 | $10 |
| Sonnet 4.6, 4.5, 4 | $3 | $3.75 | $6 | $0.30 | $15 |

Among Opus models, each step down the table raises all five rates. Claude Opus 4.1 and Claude Opus 4 are the most expensive entries in Anthropic's whole price list. Both are retired with exceptions: Opus 4.1 continues on Claude Models on Google Cloud (Google managed) and Bedrock, and Opus 4 on the former only.

The Sonnet 5 generation differs in one column. A hit is 0.05x base input on Claude Sonnet 5.6 and 5.5 and 0.1x on Claude Sonnet 5. Sonnet 5's $2/$10 input/output price was announced at launch as introductory through August 31, 2026. It is now standard, and the rise to $3/$15 that was scheduled for September 1, 2026 will not happen.

In the $3 tier, Claude Sonnet 4.5 is retired apart from Amazon Bedrock (`bedrock-runtime`), and Claude Sonnet 4 is retired apart from Claude Models on Google Cloud (Google managed).